"Department KPIs" is the third level on the AI maturity curve in Anthropic's guide "The AI Investment Firm". Departments at this level rebuild their workflows as plugins or managed agents tied to a KPI (key performance indicator), and Claude does the work while a person checks it. Two conditions apply before moving up. The evals (evaluations) must show that the agent meets the owner's standard, and governance must cover who publishes skills, what data each workflow reaches, and who owns the results.